# Local testing and production compared for a Zoom Team Chat bot

The chatbot setup example in the partner-built Zoom plugin (team-chat skill, Anthropic's knowledge-work-plugins repository) runs its sample bot in two settings. One is a developer's machine exposed through ngrok, a tool that gives a local server an HTTPS URL. The other is a cloud host.

| | Local testing | Production |
|---|---|---|
| Where the server runs | Your machine, started with `node server.js` | Heroku, AWS Lambda, Google Cloud Run, Digital Ocean App Platform, or Vercel (with serverless functions) |
| Address | The ngrok HTTPS URL | A publicly accessible URL with a required HTTPS endpoint |
| Bot Endpoint URL | For instance `https://abc123.ngrok.io/webhook` | Updated in Zoom Marketplace to the production URL |

The Bot Endpoint URL is the address to which Zoom sends the bot's events. It is first set by opening the app in Zoom Marketplace and choosing Features → Team Chat Subscription. There the developer enters the public HTTPS address followed by `/webhook`, sets a Slash Command (`/mybot` in the example) and clicks Save. Updating that URL is one of the example's requirements for deployment.

Environment settings differ as well. The production file uses production credentials and the production Bot JID, the bot's identifier, and it adds `NODE_ENV=production`:

```bash
# Production .env
ZOOM_CLIENT_ID=your_production_client_id
ZOOM_CLIENT_SECRET=your_production_client_secret
ZOOM_BOT_JID=v1abc123xyz@xmpp.zoom.us  # Production Bot JID
ZOOM_VERIFICATION_TOKEN=your_production_token
ZOOM_ACCOUNT_ID=your_account_id

PORT=4000
NODE_ENV=production
```

The port is `4000` in both the local and the production file.